A researcher comparing runs in Claude Code wants Opus 4.6 to work from one set thinking allowance each time, so that her trials share the same configuration.

On Opus 4.6 and Sonnet 4.6, setting `CLAUDE_CODE_DISABLE_ADAPTIVE_THINKING` to `1` disables adaptive reasoning. Claude Code then falls back to a fixed thinking budget, which `MAX_THINKING_TOKENS` controls.

```bash
export CLAUDE_CODE_DISABLE_ADAPTIVE_THINKING="1"
claude
```

She sets `MAX_THINKING_TOKENS` alongside it to choose the budget.

The switch won't carry over if she extends the study to other models. Fable models, Sonnet 5 and later, Haiku 5.5, and Opus 4.7 and later always use adaptive reasoning, and the variable has no effect on them.